**Three agents compared: deal-debrief, playbook-monitor and renewal-watcher**

The listing for Commercial Legal, a contract plugin for Claude, includes three agents next to six other components (amendment-history, cold-start-interview, customize, escalation-flagger, matter-workspace and nda-review). The agents differ in what starts them, what they look at and what they produce. A playbook deviation, mentioned below, is a departure from one of the team's clause positions.

| Agent | What starts it | What it looks at | What it does |
|---|---|---|---|
| deal-debrief | Weekly by default, Monday morning | Recently signed agreements that contain playbook deviations | Surfaces them and prompts the attorney to log context while memory is fresh |
| playbook-monitor | Data-triggered | The deviation log | Proposes playbook updates |
| renewal-watcher | Scheduled, weekly by default | The renewal register | Posts what is coming up |

Both deal-debrief and renewal-watcher follow the calendar, but they face opposite directions: deal-debrief looks back at deals recently signed, while renewal-watcher looks ahead at upcoming renewals. The posts from renewal-watcher go to the channel named in `~/.claude/plugins/config/claude-for-legal/commercial-legal/CLAUDE.md`.

Unlike those two, playbook-monitor responds to data. It makes a proposal when a clause position has been deviated from often enough to suggest that the playbook no longer matches how the team actually practices.